A plugin that people can't remove, and that Claude Desktop installs again at every sync, is the behavior that v19.9903.0 (2026-12-10) introduced for third-party (3P) deployments. It applies to a `marketplace.json` hosted on the organization's gateway or configuration server. Administrators who want removal to be possible use the `auto_install` mark, while the locked behavior goes with the mark `required`.